Roughly doubling the agent count is the price of having every item reviewed in a Claude Managed Agents (beta) dynamic workflow run. With 800 documents, one reader and one reviewer each would come to about 1,600 agents, beyond the run's limit of 1,000, so each agent should be given several documents. A user who prioritizes low cost or speed gets no review step at all. Nor does the pattern extend to a Q&A or support agent handling single questions, which gains no extra checkers from it. These are the boundaries of the second look.